**Q: Got a GitHub Actions example for running agent evals against Claude Code?**

A: Anthropic's AI-native SDLC playbook shows one as `.github/workflows/agent-evals.yml`:

```yaml
name: Agent evals
on:
  pull_request:
    paths: ['CLAUDE.md', '.claude/**']
  schedule:
    - cron: '0 2 * * *'
jobs:
  evals:
    runs-on: ubuntu-latest
    steps:
      - uses: actions/checkout@v4
      - run: npm install -g @anthropic-ai/claude-code
      - name: Run eval suite
        env:
          ANTHROPIC_API_KEY: ${{ secrets.ANTHROPIC_API_KEY }}
        run: |
          for eval in evals/*.json; do
            claude -p "$(jq -r '.prompt' $eval)" \
              --allowedTools "Read,Edit,Bash(make test)" \
              --output-format json > result.json
            ./evals/check.sh "$eval" result.json
          done
```

The workflow fires on pull requests touching `CLAUDE.md` or `.claude/**` and on the cron schedule `0 2 * * *`. It installs Claude Code through npm and takes `ANTHROPIC_API_KEY` from secrets. For each file in `evals/*.json`, it extracts the prompt with `jq`, passes it to `claude -p` with the allowed tools `Read,Edit,Bash(make test)`, writes JSON output to `result.json`, and hands the eval file and the result to `./evals/check.sh`.